The head of a small research desk wants her analysts to collect the same company-published material every time they pick up a new name. One analyst reads a single earnings call, another reads five years of them, and she wants a standard.

Task 1 (Company Research) of the initiating-coverage skill supplies one. The skill belongs to the equity-research plugin in Anthropic's GitHub repository anthropics/financial-services. From a company's website and its investor relations (IR) pages, the task gathers four kinds of material: investor presentations, earnings transcripts for the last 2-3 quarters, press releases and product documentation.

These count as primary company sources, listed next to SEC filings for public companies. For her desk, the transcript question has a definite answer: collect the last 2-3 quarters.